`client.beta().sessions().resources().add(...)` attaches a file to a Managed Agents session that is already open. This Anthropic Java SDK method takes the session ID first and a `ResourceAddParams` object second; that class lives in `com.anthropic.models.beta.sessions.resources`. The builder method `betaManagedAgentsFileResourceParams(...)` wraps a `BetaManagedAgentsFileResourceParams` holding the ID of a previously uploaded file.

```java
import com.anthropic.models.beta.sessions.resources.ResourceAddParams;

var resource = client.beta().sessions().resources().add(session.id(), ResourceAddParams.builder()
    .betaManagedAgentsFileResourceParams(BetaManagedAgentsFileResourceParams.builder()
        .fileId(file.id())
        .build())
    .build());
```